Two layers can end up responsible for the same trace headers: your HTTP client instrumentation and the Anthropic SDK. You can leave the job to the instrumentation and still receive the SDK's OpenTelemetry spans, since only the trace context and baggage headers are switched off. In Python:

```python
from anthropic import Anthropic

client = Anthropic(open_telemetry={"propagation": False})
```

The environment variable `ANTHROPIC_OPEN_TELEMETRY_PROPAGATION=false` does the same when the client isn't given `open_telemetry`. The C# SDK is the only one without this setting, which is named `propagation`.